**What triggers a cancel request for a task Claude is waiting on**

Claude Code sends a Model Context Protocol server a request to cancel an MCP task, its long-running job for a tool call, when a call that Claude was waiting on gets cut short. In an interactive terminal session where you've made Claude wait for the result, three events do that: the wall-clock limit runs out, the idle timeout is reached, or you press `Esc`. Each one ends the call.